A school librarian is preparing a handout on how open projects set community rules, and she wants to note where each project's rules came from. One entry on her list is anthropics/k12-teacher-skills, Anthropic's GitHub repository containing the source code and evaluation framework for the agent skills included with Claude for Teachers. She needs to know whether its rules were written from scratch or based on an existing document.

The repository's Code of Conduct, kept in the file `CODE_OF_CONDUCT.md`, ends with an Attribution heading that settles the question: "This Code of Conduct is adapted from the Contributor Covenant, version 2.1." For her handout, the accurate entry is that the anthropics/k12-teacher-skills Code of Conduct is an adaptation of the Contributor Covenant, and that the version it draws on is 2.1.